**Do plugin evals call my real MCP servers?**

*My Claude Code plugin bundles a couple of MCP servers. When I run `claude plugin eval`, are those started, or is something faked?*

By default the calls are mocked. The default mode, `--mocks record`, answers MCP tool calls from mocks and saves agent-mock answers for replay. Two options bring in the real servers:

- `--mocks off` ignores mocks and starts the plugin's real MCP servers.
- `--allow-real-servers`, used with `--mocks record`, also starts real servers, but only those that have no mock.

Claude also needs a grant for real servers' tools, named in the form `mcp__plugin_<plugin>_<server>__<tool>`:

```bash
claude plugin eval . --allow-real-servers \
  --allow-tools "mcp__plugin_my-plugin_github__*"
```

Mocked MCP tools are pre-approved and need no grant.